The author of a gardening-advice agent reasoned that page reading and search happen on Anthropic's side, so tightening the container's network should leave them alone. Instead, the agent reports errors when opening a seed catalog, and searches come back thin. In Claude Managed Agents, `web_search` and `web_fetch` do run on Anthropic's servers, but with `limited` networking the environment's `allowed_hosts` applies to them as well. A `web_fetch` call for a URL on a host that `allowed_hosts` does not match returns an error result to the agent. `web_search` omits results from hosts that the list does not match. The remedy is to list the sites:

```json
{
  "networking": {
    "type": "limited",
    "allowed_hosts": ["www.example.com"]
  }
}
```

The same sites also belong in the tool's `allowed_domains`. Any host added this way is open to the sandbox container too.